"Delegate callback gaps" is the second category in the Zoom plugin's troubleshooting guide for the Zoom Meeting SDK on macOS. The guide gives two requirements for it. Delegates and controllers have to be registered before the feature is used, and coordinator and service objects have to stay strongly referenced through the session lifecycle. The Zoom plugin is a Claude plugin kept in the anthropics/knowledge-work-plugins GitHub repository.